A quarterly reporting suite often needs a spreadsheet of analysis, a slide summary and a formal written report. Claude can produce all three through Anthropic's document Skills, called in that order from Python: `xlsx` for the workbook with its calculations and charts, `pptx` for the deck of insights, and `pdf` for the report that records the process. This Excel, PowerPoint, PDF sequence is the automated reporting pipeline shown in the Claude Cookbook notebook "Claude Skills for financial applications" (October 15, 2025).